`versions` is an array on each Artifact returned by the Claude Compliance API's `GET /v1/compliance/apps/code/artifacts`. It covers up to roughly 20 of the most recently published versions; older versions are not retained. Each entry is metadata only: `id`, `created_at` and `name`. The content of a version is downloaded with `GET /v1/compliance/apps/code/artifacts/{artifact_id}/versions/{version_id}`. The array is empty for a Claude Doc or a Claude Sheet.

```json
"versions": [
  {
    "id": "1741803761-9f3a",
    "created_at": "2025-03-12T18:22:41.123456Z",
    "name": "Team dashboard"
  }
]
```